"Design infrastructure for resilience and flexibility" is the third project in Michael Moore's Anthropic article "Seven security projects for defenders to start now," dated December 18, 2026. Its first step is to choose one critical service and find out how long it takes to rebuild from scratch, without using the production identity provider or any credential an intruder could hold. Moore writes that some attacks will get through, so the goal is to limit how far an intruder can go and how long recovery takes.